**Do sampling tweaks affect the watermark on generated text?**

A marketing-copy platform counts on the text watermark being present in the drafts that Claude writes. While testing through an official OpenAI SDK, one engineer proposes adjusting `top_p` and `temperature` per campaign to change the style of the slogans.

That proposal carries a risk in the OpenAI SDK compatibility layer for the Claude API. Depending on the model, text generated for a request that sets `temperature` or `top_p` to something other than the Claude API's default might not carry the watermark. An application that relies on the watermark should omit both parameters from its requests.

There is a second reason to drop them on newer models. On Claude 4.7 and later models and Claude Mythos Preview, a `temperature` below 1 or a `top_p` other than `0.99` returns a 400 error through this layer.